**API-key-only and token-only sessions get no synced skills**

A Claude Code terminal session that authenticates with just an API key has no claude.ai credential, so the skills enabled on claude.ai never download into it. Any other session without a claude.ai credential is in the same position. Skills also stay absent when `CLAUDE_CODE_OAUTH_TOKEN` is the session's only credential and `~/.claude.json` holds no account. In these cases the outcome is identical with or without the environment variable `CLAUDE_CODE_SYNC_SKILLS`.